A grant application for a community garden's planting-advice chatbot needs a cost line for the Claude API. The volunteer writing it has read the token rates for Claude Sonnet 5.6, $2 per million base input tokens and $10 per million output tokens, and knows that payments are in USD. One pricing question remains unanswered, and she has been polling friends for guesses.

Anthropic takes additional questions about Claude API pricing by email, at support@anthropic.com, so that is where her question belongs. The sales address, sales@anthropic.com, serves a different purpose: enterprise customers use it to discuss custom pricing, such as volume discounts that are negotiated case by case. For the most current prices, she can also check the Claude pricing page at claude.com/pricing.